**We call Claude through a cloud provider, so I assumed preserved thinking was only a concern for people on Anthropic's own API. Is that right?**

No. Preserved thinking is the feature that decides whether a supported model, such as Claude Opus 5.6 or Claude Haiku 5.5, can use a thinking block returned from an earlier turn, and it is stable on all of these platforms:

- Claude API
- Amazon Bedrock
- Amazon Bedrock (bedrock-runtime)
- Claude Platform on AWS
- Claude Models on Google Cloud (Anthropic managed)
- Claude Models on Google Cloud (Google managed)
- Microsoft Foundry

Code that reaches a supported Claude model through any of them should send assistant turns back exactly as received.